Tasks t11 and t12 in `evals/golden.jsonl`, the end-to-end eval of the anthropics/single-agent-loop-kit support-desk example, each cross two domains. The example's answer key points to them as something an audit should notice. In its words, they "are where a router that passes summaries between specialists is most likely to drop something." The starting system, a router plus six subagents for the fictional Tamberwick Home, is the system being audited.